**What kinds of spend limits does Claude Enterprise have, and which should I set up first?**

Spend limits are your primary consumption control, and they exist at three levels: organization, group (using role-based access controls), and individual user. Optional pooled budgets are also available, giving a group one shared monthly amount.

The recommended starting point is group-level limits together with per-user limits. These give precise, targeted control without the risk of cutting off the whole organization when a limit is reached. Assign group caps as the baseline, then override at the user level for outliers. A typical outlier is a non-technical PM who needs Claude Code for a specific project. An individual limit always overrides the group limit.